**When Claude Code's idle compaction triggers**

Claude Code's idle compaction, which summarizes a long terminal conversation that has been left alone, depends on two conditions. The conversation must have been idle for about 54 minutes, and it must hold 200K tokens or more. The timing is set against the prompt cache, which expires after one hour, so the compaction lands just ahead of that expiry. The 200K-token figure is a minimum that a user can move with CLAUDE_CODE_IDLE_COMPACT_MIN_TOKENS in Claude Code 2.1.290 or later.